The `cold-start-interview` skill in Anthropic's ip-legal plugin tells Claude to read the practice profile at `~/.claude/plugins/config/claude-for-legal/ip-legal/CLAUDE.md` and act on its state:

- If the file does not exist, Claude starts the interview.
- If it contains `<!-- SETUP PAUSED AT: -->`, Claude greets the user and offers to resume from that section.
- If it has `[PLACEHOLDER]` or `[Your Company Name]` markers but no pause comment, Claude offers to start fresh or to resume where the placeholders begin.
- If it is populated, with neither placeholders nor a pause comment, Claude skips the interview unless `--redo` is passed.